`expires_in` and `access_token` are the fields to look for when verifying Workload Identity Federation between Azure and the Claude API. Run the token-fetching and exchange sample from the Azure resource itself. A working setup returns status `200`, an `access_token` that begins with `sk-ant-oat01-`, and `expires_in` expressed in seconds. When Anthropic rejects the exchange, the reply is an opaque `401` `authentication_error` whose message reads `Authentication failed`, with no cause given.